Offboarding a customer from Enterprise Frontier Safeguards (EFS) is the task that a platform faces when it offers EFS to its own customers and needs to end it for one of them. The actions involved include moving the customer's traffic off EFS, removing the customer's eligibility mark, or deleting the customer's user profile, which is the record whose `programs.efs` field carries that customer's EFS status. After the platform removes the eligibility mark, a `null` value in `programs.efs` is expected. Moving traffic is also the response when `programs.efs.status` reads `rejected` for an EFS customer.